A logistics company's platform engineer has built a new shipment-tracking MCP (Model Context Protocol) server on the internal network. Colleagues already reach the warehouse server from claude.ai through a running MCP tunnel in Claude Enterprise, and they want tracking data as well.

The running tunnel can serve the new server once two pieces exist. First, the engineer adds a route to the tunnel stack, a line that maps a name to the server's internal URL. Second, someone with the Owner or Primary Owner role adds a custom connector for that server in claude.ai. The engineer handles the deployment side, and the Owner handles the claude.ai side.

If a teammate had already added a route for the tracking server and nobody had created its connector, the route step would be skipped. The Owner would only add the connector.